**Tailoring eligibility to one indication**

No active central nervous system (CNS) metastases, candidacy for a particular procedure, a defined level of symptom severity, and disease that is measurable under the RECIST tumor response criteria are all ways an eligibility list can be fitted to a single indication and intervention. They are the examples given for the three to five extra inclusion criteria that Claude writes under the heading Disease/Intervention-Specific Criteria, in Step 2 of the clinical-trial-protocol skill in Anthropic's GitHub repository anthropics/healthcare.